**Why MCP dropped sessions even after the load-balancer problem was addressed**

Running the Model Context Protocol behind a load balancer with no sticky routing was addressed by SEP-2575, which eliminates the `initialize` handshake. Sessions could have survived that change as an optional feature that servers enable when they want it. The proposal that rejected this middle path and deleted sessions outright is SEP-2567, titled "Sessionless MCP via Explicit State Handles". It was created on 2026-03-11 and has reached Final status.